**Q: I assumed the Cookbook's Claude grader gives partial credit when a response gets most of the rubric right. Does it?**

It doesn't. The grader prompt in the Claude Cookbook recipe "Building evals" (March 3, 2024) sets an all-or-nothing standard. It tells Claude: "An answer is correct if it entirely meets the rubric criteria, and is otherwise incorrect." The rubric is the written description of what a correct answer must contain, and the only labels are 'correct' and 'incorrect'.

The recipe's workout question shows the effect. Its rubric requires 50 or more reps of pulling leg exercises, 50 or more reps of pulling arm exercises, and ten minutes of core work. By the prompt's standard, a plan that covers the legs and arms but omits the core work is incorrect, the same label as a plan that meets none of the criteria.